# How long a Claude Code stream survives on pings behind a Claude apps gateway

When Claude thinks for a long time, a streamed response in Claude Code can deliver its first event, `message_start`, and then carry nothing but pings. Claude Code does not wait on such a stream forever. The environment variable `CLAUDE_STREAM_IDLE_TIMEOUT_MS` governs the wait, and its default is `300000`.

The variable's value is shorter than the time the stream actually stays open. For a Claude apps gateway whose upstream (the service the gateway forwards model requests to) is anything other than `provider: anthropic`, a pings-only stream lasts roughly 7.5 minutes beyond the configured value:

| Value | Approximate pings-only lifetime |
| - | - |
| `300000` (default) | 12.5 minutes |
| `900000` | 22.5 minutes |
| `1800000` | 37.5 minutes |

A deployment that has never changed the variable therefore loses a stream after about 12.5 minutes of pings, and turns with longer thinking fail. The remedy is a value that holds the stream open through the longest thinking pause your developers see. An administrator who doesn't know that length should begin with `1800000`.

A larger value also lengthens the wait when something has gone wrong. If an upstream hangs while the gateway goes on sending pings, plan for as many as two streams of the full pings-only length before Claude Code gives up on streaming. At `1800000`, that means up to two streams of about 37.5 minutes each.

These figures do not apply when `provider: anthropic` is the model's only upstream. That configuration has its own, longer times.